**Delete Spend Limit in a Claude Enterprise organization**

Delete Spend Limit, the Claude API's beta endpoint `DELETE /v1/organizations/spend_limits/{spend_limit_id}`, deletes a per-user override when the organization is a Claude Enterprise organization. A per-user override is a spend limit set for an individual member. Once it is gone, the member falls back to any inherited spend limit at that period. The endpoint cannot delete a Claude Enterprise organization's seat-tier, group or organization-level spend limit rows.